A developer at an investment firm wants to adapt an automated one-slide deal summary and needs to know how it is assembled. The S&P Global funding-digest skill, in the anthropics/financial-services repository, builds it with the JavaScript library pptxgenjs:

```javascript
const pptxgen = require("pptxgenjs");
const pres = new pptxgen();
pres.layout = "LAYOUT_16x9";
pres.title = "Deal Flow Digest";

const slide = pres.addSlide();
const SLIDE_W = 13.33; // 16:9 slide width in inches

pres.writeFile({ fileName: "/home/claude/deal-flow-digest.pptx" });
```

Between `addSlide` and `writeFile`, five parts go on in order: a dark header bar, four stat cards (Total Raised, # Rounds, Avg Pre-Money, Largest Round), key takeaways with logos, a top deals table with Capital IQ links, and a footer. The table is centered with `x = (SLIDE_W - tableWidth) / 2`. For shadows and repeated styles, the skill tells Claude to use factory functions, not shared objects, following the pptxgenjs pitfalls guidance.